**Does switching the delivery channel remove any MCP interaction?**

A developer comparing ways to move Model Context Protocol (MCP) messages between client and server does not have to check which core interactions each option supports. Under the 2026-07-28 specification, plain request and response, multi round-trip requests, and subscriptions are all available whichever option is used. Only the framing and delivery of messages vary, and the layer responsible for those two jobs is called the transport.